For a structural-drafting assistant, the developer set up one model to do the work and a second to offer guidance along the way. She upgraded only the working model to Claude Mythos 5.2, left the other setting alone, and started receiving 400 errors.

Her setup uses the advisor tool, in which the executor model carries out the task and the advisor model is consulted. As of November 9, 2026, an executor of Claude Fable 5.2 or Claude Mythos 5.2 accepted only two advisors:

- Claude Fable 5.2 (`claude-fable-5-2`)
- Claude Mythos 5.2 (`claude-mythos-5-2`)

Any other advisor returned a 400 error, so she must update both settings together. Claude Mythos 5.2 was limited to organizations verified through Anthropic's verification programs.